# Claude for Healthcare in Three Stages: v1, the Single Plugin and Planned Changes

The README of the GitHub repository anthropics/healthcare describes an earlier packaging, the present one, and two changes still to come.

**Stage 1: v1.** Claude for Healthcare came as per-skill and per-server plugins named `prior-auth-review`, `fhir-developer`, `clinical-trial-protocol`, `cms-coverage`, `icd10-codes`, `npi-registry` and `pubmed`.

**Stage 2: the single plugin.** One `healthcare` plugin bundles skills for payer, provider, pharma and general engineering work, with hosted MCP (Model Context Protocol) servers connected. The README says the bundle stays cheap because a skill loads only when it is relevant. The seven v1 names remain installable, though only as deprecated aliases that resolve into this plugin.

The plugin lives in `plugins/healthcare/`, which contains `skills/` (procedures Claude reads), `agents/` (specialists for narrow judgments), `workflows/` (pipeline jobs run via `/workflows`) and `.mcp.json`. Elsewhere in the repository are `.claude-plugin/marketplace.json`, the `managed-agents/` folder of agent.yaml templates for the Managed Agents API, and `servers/`, which is for customer-hosted MCP server source runnable with npx/uvx.

**Stage 3: announced for later.**

- The aliases will be removed in a future release, and users are told to switch to `healthcare@healthcare`.
- Servers for customer-private data, such as FHIR and claims feeds, will live in `servers/` as runnable packages.